**Which flags in the event stream say what to keep?**

*I have a hand-written consumer for Claude API streams and want to add Resumable Messages support with the fewest changes. What new fields matter?*

Two booleans tell you what to keep in this beta feature:

* `incomplete`, on `content_block_stop`, is `true` when the block didn't finish. Leave that block out of `content`.
* `replayed`, on `content_block_delta`, is `true` when the paused response already returned that output.

```sse
event: content_block_stop
data: {"type": "content_block_stop", "index": 1, "incomplete": true}
```

```sse
event: content_block_delta
data: {"type": "content_block_delta", "index": 0, "replayed": true, "delta": {"type": "text_delta", "text": "An ind"}}
```

The first example comes from a paused stream and the second from the request that resumes it. Replayed deltas still count when you build blocks; skip them only in a display that already showed them.